Call queue analytics and call queue recordings in Zoom Phone sit under different granular OAuth scopes, according to the partner-built Zoom plugin for Claude. Recordings have their own pair, `phone:read:list_call_queue_recordings:admin` and `phone:read:list_call_queue_recordings:master`, listed for Get call queue recordings. Analytics reuse the pair for listing queues, so both List call queue analytics and List call queues are shown with `phone:read:list_call_queues:admin` or `phone:read:list_call_queues:master`.